**Q: Same Claude model, same effort, same prompt. How much can an eval score really move between runs? A second run feels like superstition.**

It can move a lot. In one measured cost search, the winning model × effort cell passed at 11 of 20 on a single repeat and later drew 6 of 20 on the identical configuration. That first pass was one point over the quality floor, inside the noise bar. Swings of that kind are why a narrow pass needs a second run (n >= 2) before it is promoted to incumbent, the cell whose cost then decides which other cells get pruned. Those figures come from one eval, so measure the spread on your own by repeating your baseline, and use that as your noise bar.